The FreshBooks connector for Claude, according to its marketplace listing, reports profitability on demand. A user can ask Claude how profitable the business was last month, last quarter or all year. The answer is a breakdown of revenue, expenses and profit drawn from the user's FreshBooks account, and the listing says there are "no reports to run, no dashboards to dig through."